**Q: I'm curious what ordinary people have really made with Vibecode. Are there concrete examples, or is it all to-do lists?**

Anthropic's case study on Vibecode, the phone-based app builder powered by Claude, describes two specific apps. One user built a marketplace app for land sales in Australia, with property listings and full transaction capabilities. Another created a virtual sensory board designed for children with autism or sensory processing needs, which turned a phone into an accessible therapeutic tool. More broadly, Vibecode users have built wellness apps, internal business tools, AI-powered applications, health and fitness trackers, and retail platforms. The case study notes that each of these categories previously required professional development teams.